**Preventing Claude from stopping with JSON hook output**

Imagine that tests are still failing when Claude finishes responding in Claude Code, and you want it to carry on. A hook on the `Stop` or `SubagentStop` event can return JSON that refuses the stop and explains what remains:

```json
{"decision": "block", "reason": "The tests still fail. Fix them before you stop."}
```

Claude gets the explanation from `reason`. When the hook has no objection, it leaves the blocking field out and Claude is free to stop. That field is `decision`, with the value `"block"`.